The lead-triage skill in Anthropic's Small Business plugin, published in the GitHub repository anthropics/knowledge-work-plugins, gives each HubSpot lead a company fit score from 0 to 25. Company fit is one of four dimensions that are summed into a 0–100 composite, and it measures how well the lead's company matches an ideal customer profile (ICP). When the business owner hasn't stated an ICP, the skill applies a default: any industry, with 1–50 employees.